**Q: I've got the model and the valuation done but skipped the company research step. Can the initiating-coverage skill just make the financial charts and leave the others out?**

The skill doesn't allow that. Task 4 (Chart Generation) of the initiating-coverage skill in Anthropic's financial-services repository draws on four inputs. The Task 1 company research document feeds 9 charts, the Task 2 financial model with all 6 tabs feeds 8, the Task 3 valuation tabs added to that model feed 6, and external data access feeds 2. When any of Tasks 1, 2 or 3 is incomplete, Claude is told to stop immediately and say which tasks must be completed first, which for you is Task 1. Creating placeholder charts is prohibited, and so is skipping charts because data is missing.